**Q: AI Fluency for Builders: how long is it, and do I get anything for finishing?**

Plan on about 3 hours. AI Fluency for Builders, a Claude Academy course for product people, engineers and makers, contains 9 lessons and 1 quiz. Finishing does come with a credential in the form of a completion badge. The badge is tied to the quiz: you earn it by completing the final course quiz, which sits in the closing "Wrapping up" part of the course.